The main thread of a Claude Managed Agents session can keep talking with the user while many agents work, and it can look in on one running job or several to report how far along they are. It has that freedom when a program, written by Claude but orchestrating without Claude's direct involvement, carries context and results between the agents. Such a program is a dynamic workflow, one of the approaches in the multiagent orchestration beta.